**Q: I'm pruning tool results myself in a Claude API agent loop. Do I have to summarize every one?**

No. A client-side pruner can leave small results alone and collapse only the bulky ones to a one-line extract. The Claude Cookbook's Python example is applied to each `tool_result` payload. It returns content under 2,000 characters unchanged and replaces anything longer with a row count:

```python
def keep_extract(content):
    if len(content) < 2000:
        return content
    rows = content.count("\n")
    return f"[claims ledger: {rows:,} rows reviewed; full listing dropped after use]"
```

Be careful on models that run a preserved thinking check. There, collapsing an earlier tool result counts as editing history and invalidates every later thinking block, so the next request can be rejected. On those models, use server-side context editing or compaction, or drop the affected thinking blocks when you prune.